**Context isolation in the math-olympiad skill**

The math-olympiad plugin in the GitHub repository anthropics/claude-plugins-official contains a skill that solves competition math problems and then checks the proofs. Step 3 of its workflow, "Clean the solution", carries the label "context isolation — the #1 lever". The skill's reasoning is that a solver's thinking trace biases a verifier toward agreement, because a long chain of reasoning reads as supporting evidence even when the conclusion is wrong.

Cleaning happens before any verification. The skill tells Claude to remove three kinds of material: everything in the thinking blocks, prose such as "Let me try...", "Actually wait..." and "Hmm", and every false start or backtrack. Only the Method, Proof and Answer sections of each solver's output are extracted. What remains is the problem statement and the clean final argument, so the verifier never sees how the solver got there.

Step 4 hands each cleaned solution to a fresh verifier agent. That agent sees the problem statement and the cleaned solution and nothing more, uses no tools, and is told to attack the proof rather than grade it. Its prompts come from `references/adversarial_prompts.md`, and the full list of attack patterns is in `references/verifier_patterns.md`.

When several verifiers vote on a solution in step 5, the isolation has two parts, which the skill calls "dual context-isolation". Each verifier is blind to the solver's thinking trace and also to the other verifiers' verdicts. Each thinks it is the first, so none receives social proof such as "3 agents already confirmed this". The skill also forbids a solver from verifying its own solution: the check needs a different agent with fresh context.